A connector's tool result may show just a file path and a brief preview because, as can occur in some organizations, the output was saved to a file. The saved text is appended at the end of that result in Compliance API remote session transcripts (Claude Enterprise only), as one entry or several, though it may be absent, as with a result too long to display in the conversation. Each entry begins with the line `[Text from file <path>]`.